**Formats covered by applying-brand-guidelines**

The `applying-brand-guidelines` example skill in Anthropic's claude-cookbooks repository gives three file formats their own document standards. PowerPoint presentations get slide templates and layout rules. Excel spreadsheets get cell formatting standards and chart defaults. PDF documents get a page layout and section formatting. All three are written for the skill's fictional sample brand, Acme Corporation, under the "Document Standards" heading of its `SKILL.md`.